Browsers send an `OPTIONS` preflight before any request with custom headers, so a Claude Office add-in bootstrap endpoint behind API Gateway or Cloud Functions has to be configured to answer it. Anthropic's claude-for-msft-365-install guide allows a `*` wildcard for headers, calling it safe because the Entra token provides the security, and noting it keeps preflights working if the add-in adds headers later. The origin stays fixed at `https://pivot.claude.ai`. These are the three headers recommended for `bootstrap_url`:

```
Access-Control-Allow-Origin:  https://pivot.claude.ai
Access-Control-Allow-Methods: GET
Access-Control-Allow-Headers: Authorization, X-Claude-User-Agent, *
```